**`client.beta.organization.externalStorage`: create, retrieve, update, list (Anthropic TypeScript SDK)**

`client.beta.organization.externalStorage` is the beta resource for an organization's external storage, with the base path `/v1/organizations/external_storage`. Its `create`, `retrieve` and `update` methods each return a `BetaExternalStorage`, and its `list` method returns a `BetaExternalStoragesPageCursor`. `retrieve` and `update` take `externalStorageID` before the parameters object, while `create` and `list` take only the parameters object.

```ts
client.beta.organization.externalStorage.create({ ...params });                      // POST base path
client.beta.organization.externalStorage.list({ ...params });                        // GET base path
client.beta.organization.externalStorage.retrieve(externalStorageID, { ...params }); // GET .../{external_storage_id}
client.beta.organization.externalStorage.update(externalStorageID, { ...params });   // POST .../{external_storage_id}
```